**Pro and Max sessions missing from an OpenTelemetry dashboard**

Callum looks after a usage dashboard fed by an OpenTelemetry collector, the service that receives exported telemetry data. The collector is named only in server-managed settings. After an update, data from contractors who use Claude Code on Pro and Max plans mostly stopped arriving.

This matches a change in Claude Code 2.1.359 (January 5, 2027). Most sessions on a Free, Pro or Max plan no longer export OpenTelemetry data to a collector that only server-managed settings name.

Two conditions define the change, and Callum checks both: the session is on a Free, Pro or Max plan, and server-managed settings are the only place that names the collector. It applies to most such sessions, not all, so some data from those plans can still appear.